**My CI step asserts `result.type == "completed"` on the workflow run and passes the build. Enough?**

No, that assertion proves less than it seems to. In Claude Managed Agents (beta), `{"type": "completed"}` on `workflow_run.status_ended` means that the workflow, the program the agent wrote to run other agents, finished running. It says nothing about whether the work passed. A run can end `completed` although work on some of its threads failed, or a thread couldn't be created.

To catch failures, have the step read the events of each of the run's threads. Those are the threads whose `session.thread_created` event had the run's `workflow_run_id`.